The `ma-diligence-columns.md` reference in Anthropic's claude-for-legal tabular-review skill lists common additions to its standard M&A column set by deal type. For tech or IP-heavy targets, it suggests columns on source code escrow, open source restrictions, data rights, model training rights and API access. For healthcare or life sciences targets, it suggests BAA presence, regulatory filing obligations, FDA correspondence and clinical trial obligations. These are added on top of the default "M&A Diligence — Standard" schema.